**Finding daily plugin installs and invocations through the Claude API**

An organization that wants to see install and invocation usage for each of its plugins on a particular day can retrieve those figures from the Claude API's organization analytics API. The data is broken out plugin by plugin and comes back with pagination, so it can be retrieved one page at a time. The request that returns it is:

```
GET /v1/organizations/analytics/plugins
```

In the API reference, this operation is listed under Plugins and is named Get Plugin Usage.